**Controlling who can put code into Claude's Slack sessions**

To control who can introduce code into Claude's sessions in Slack, an organization has to look at who can add plugins to a Claude Tag Bundle, the object that supplies Claude's tools in attached channels and workspaces. Plugins execute code: after one is added, sessions using that Bundle run its hooks and MCP servers. Through the beta Claude Tag API, offered only to Claude Enterprise organizations, one scope on an Enterprise Admin API key is all it takes to add a plugin. That scope is `write:claude_tag`, so keys that have it should go to a limited set of holders.